**`mock_tool_execution` and its finance tools**

`mock_tool_execution(tool_name, tool_input)` stands in for real tool execution in the Python Claude Cookbook recipe "Tool search with embeddings" (November 24, 2025). It exists for demonstration only, and a real application would call actual APIs or services. For `get_stock_price`, `convert_currency` and `get_market_news` it returns JSON strings of random or placeholder data. `calculate_compound_interest` is the finance exception, because its result is computed from the inputs. An unrecognized name reaches a generic fallback:

```python
return json.dumps(
    {
        "status": "executed",
        "tool": tool_name,
        "message": f"Tool {tool_name} executed successfully with input: {json.dumps(tool_input)}",
    }
)
```